A 200 response whose `type` reads `"telemetry_destination_workspace_deleted"` tells a Claude API caller that a workspace has come off a telemetry destination's workspace list. Two more fields accompany it, `telemetry_destination_id` for the destination and `workspace_id` for the workspace. This confirmation is a `BetaDeletedTelemetryDestinationWorkspace` object, the return value of the beta Remove a Telemetry Destination Workspace endpoint.

```json
{
  "telemetry_destination_id": "telemetry_destination_id",
  "type": "telemetry_destination_workspace_deleted",
  "workspace_id": "workspace_id"
}
```